**My rule has been to pick whichever model tops the public leaderboards, even by a point or two. That gap is real performance, right?**

Not necessarily. Anthropic's article "How to evaluate new models" calls public benchmarks a useful starting place for understanding what models can do, but says benchmark margins alone can't tell the whole story at today's capability levels. It gives two reasons. Advanced models are starting to saturate many benchmarks, and small gaps between scores are sometimes due to infrastructure noise, not performance. For that reason the article turns to six teams, including Optiver, Rogo, and Walleye Capital, that test new models against the work they actually do.